Dropping a duplicate or quietly choosing a favorite is ruled out for a host application that finds two same-named skills in a single Model Context Protocol server's listing. Both must stay distinguishable, and the segments where their paths diverge are a suggested basis for telling them apart. The requirement, stated as a MUST, applies to entries returned by `skills/list` in the Skills Extension that SEP-2640 (Final, created 2026-04-23) defines.